# Questions and answers: turning Claude Code corrections into CLAUDE.md notes

**Where do corrections usually come up?**
One place is plan review. For a Claude Code change that touches more than two or three files, the recommended step is to enter Plan Mode or to ask, "Before changing anything, list the files you'll touch and what you'll do in each." You read the list, fix it in plain English with something like "skip `legacy/`, and don't touch the tests yet," and then let Claude carry it out.

**I told Claude to skip `legacy/` once. Should that go in `CLAUDE.md`?**
Not yet. `CLAUDE.md` is the project notes file sent with every turn, and the "two strikes" rule reserves it for things you have corrected a second time. First-time issues tend to be one-offs.

**It happened again. When do I write the note?**
Immediately after that session, while you still remember the fix clearly.

**If I run `/clear`, does the note disappear?**
No. `/clear` begins a fresh conversation and removes only the chat history, while project memory, including `CLAUDE.md`, remains. It cannot be undone. When the context window (the maximum text the model considers at once) is full but you still need the earlier discussion, use `/compact`, which replaces the history with a summary. A full context window is not the same thing as a usage limit.

**The `legacy/` directory has since been deleted. Can the note stay?**
Remove it. Every few weeks, read `CLAUDE.md` from top to bottom and delete whatever has stopped being true or whose reason you have forgotten. Stale notes are worse than missing ones because they actively mislead Claude.